**Q: I figured anything in our repo's `.claude/settings.json` applies to the whole team, so I added `"remoteControlAtStartup": true`. Why doesn't Remote Control auto-connect for anyone?**

`remoteControlAtStartup`, the Claude Code setting that connects Remote Control when each interactive session starts, is allowed in any settings file, but a `true` from project settings (`.claude/settings.json`) or local settings (`.claude/settings.local.json`) is ignored. A repository can therefore switch auto-connect off for its checkout, and it can't switch it on.

This works in a repository:

```json
{
  "remoteControlAtStartup": false
}
```

To turn auto-connect on, the `true` has to be set elsewhere, such as each person's `~/.claude/settings.json`. When tracing where a value comes from, check `~/.claude.json` as well, because Claude Code also reads a value that older versions left there.